Every name on a chief information officer's invitation list for AI planning sessions is a vice president or above. A colleague asks why nobody who runs experiments or assembles filings was invited, and she isn't sure it matters.

It does, in the view of Anthropic's Enterprise AI Transformation Guide for Life Sciences. When the guide lists the stakeholders whose support a life sciences organization must secure, it includes bench scientists, bioinformaticians and regulatory specialists alongside executive, scientific, clinical and regulatory, IT, and compliance and quality groups. The reason it gives is that these three kinds of practitioner "will ultimately decide whether AI tools succeed or fail."

To follow the guide, the CIO would count bench scientists, bioinformaticians and regulatory specialists as members of the stakeholder coalition and seek their support as she does that of senior leaders.